**Token cost of multi-agent systems**

Multi-agent systems, in which several LLM instances run in separate contexts and are coordinated through code, typically consume 3 to 10 times more tokens than single-agent approaches for equivalent tasks. That figure comes from Anthropic's article "Building multi-agent systems: When and how to use them," dated January 23, 2026. Anthropic attributes the overhead to three causes: each agent needs its own context, agents must exchange messages to coordinate, and results must be summarized when they are passed from one agent to another.